The `root-cause-capa` skill in Claude for Manufacturing ends its time-alignment check by having Claude state the residual uncertainty, meaning how much timing error may remain after timestamps from different plant systems have been reconciled. The skill wants a quantity: it treats "Aligned to within about two minutes" as a useful statement and "Aligned" on its own as not useful.